A DevOps contractor has agreed to prepare a client's repository for model-driven vulnerability scanning. He would rather use ready-made tooling than write his own prompts for recording what the system must defend against.

The threat-model skill does this job. It accompanies Anthropic's May 27, 2026 guide "Using LLMs to secure source code", whose repo includes skills for interactive workflows, and it walks through two steps. `bootstrap` derives a draft from the code, CVEs (publicly catalogued vulnerabilities) and git history. `interview` then walks a system owner through Shostack's four questions to refine that draft: What are we building? What can go wrong? What are we doing about it? Did we do a good job?

The output is a `THREAT_MODEL.md` file. It is used in two later steps of the guide's find-and-fix loop: Discovery, where it sets scope, and Triage, where it helps calibrate severity.